**Q: I turned header injection off on the NPS credential in the road trip planner quickstart and now park lookups fail with a 4xx. Why, and how do I undo it?**

The sandbox holds only a placeholder for the key. With header injection off, nothing substitutes it, so the next call carries the placeholder literally. The National Park Service accepts its key only in a header and rejects the request. Set the credential's `injection_location` back, where `$vault` and `$nps` hold the vault and credential IDs:

```bash
ant beta:vaults:credentials update \
  --vault-id "$vault" \
  --credential-id "$nps" \
  --auth '{type: environment_variable, injection_location: {header: true, body: false}}'
```

You can run the same experiment on the `WINDY_API_KEY` credential with the two booleans inverted, because Windy documents only body auth.